**Q: Web search tool definition for the Claude API, Python. Which fields?**

Three are required: `type`, `name` and `max_uses`. The schema is an ordinary Python dictionary:

```python
web_search_schema = {
    "type": "web_search_20250305",
    "name": "web_search",
    "max_uses": 5
}
```

Set `type` to `web_search_20250305` and `name` to `web_search`. The value of `max_uses` is a cap on the number of searches Claude can perform, five in this example. This object is all you define for Claude's built-in web search tool, because Claude carries out the searching itself. Before using it, confirm that your organization has enabled the Web Search tool in the settings console at https://platform.claude.com/settings/capabilities.